# Review notes on a Claude Tag migration checklist

An admin drafted this checklist for moving from the earlier Claude in Slack (Legacy) to Claude Tag (New) in a paired workspace:

```text
1. Scan Claude's access > Channels for "legacy Claude in Slack".
2. Leave low-traffic channels on Legacy for now.
3. Assume users' GitHub links still work in channels.
4. Done when the list has no Legacy markers.
```

**Line 1 is right but incomplete.** The marker **legacy Claude in Slack** appears in the **Changes from defaults** column for workspaces and channels set to Legacy, and each is fixed by choosing **New** for **Claude Tag version** on its **Advanced** tab. The **Slack** row, however, never carries the marker. Add a step to open **Claude's access > Channels > Slack** and switch it to **New** if its **Advanced** tab shows **Legacy (disabled)**.

**Line 2 should go.** The earlier app is retired. A mention in a channel still on **Legacy (disabled)** produces a notice or no reply. Set those channels to **New**; where a channel inherits the setting, change it on its workspace's **Advanced** tab.

**Line 3 is wrong.** Claude Tag starts without access of its own, and neither GitHub repositories nor other connections transfer from users' linked accounts. Until an admin configures connections and GitHub access, code requests in a switched channel have nothing to clone.

**Line 4 covers one of three conditions.** The finished state is no **legacy Claude in Slack** row on the **Channels** tab, the workspace listed under **Connected workspaces** on the **Slack** page, and **New** as that page's **Claude Tag version**.